Before a sprint starts, a tech lead at a logistics company has to decide how a new shipment-tracking agent will reach the company's MongoDB Atlas cluster. Three engineers have proposed three designs, and she wants a way to choose.

Claude Managed Agents, Anthropic's hosted agent loop driven through the SDK's beta surface (`client.beta.*`), supports all three, and the Claude Cookbook's MongoDB Atlas recipe compares them. With Path A, a host-side custom tool, her application runs a fixed set of queries and the database secret stays in her backend; this is the safest default. With Path B, `pymongo` inside the sandbox, the sandbox gets direct database access, which is appropriate only for a self-hosted sandbox. With Path C, a self-hosted MongoDB MCP server, the agent gets the broadest query surface, and the team has to run that server.

When the choice is unclear, the recipe's advice is to stay on Path A.